**Checking how a hosted agent run ended**

A successful request to the Python Claude Agent SDK server in "Hosting your agent", the Claude Cookbook notebook of May 22, 2026, came back with `subtype` set to `"success"`, `is_error` set to `false` and `stop_reason` set to `"end_turn"`. The same object held timing (`duration_ms`, `duration_api_ms`), the turn count (`num_turns`), the `session_id`, cost and token data (`total_cost_usd`, `usage`), and the output fields `result` and `structured_output`. All of these belong to one SDK message, the `ResultMessage`.